Create Bundle Credential is the beta Claude Tag endpoint that adds a secret for an outside service to a Bundle. With `auth.type` set to `bearer`, the credential sends fixed headers, each replacing a header of the same name that the session sent. This curl call stores an `Authorization` header for `api.example.com`, where `$BUNDLE_ID` is the Bundle's identifier, starting with `capp_`:

```bash
curl https://api.anthropic.com/v1/organizations/claude_tag/bundles/$BUNDLE_ID/credentials \
    -H 'Content-Type: application/json' \
    -H 'anthropic-version: 2026-10-21' \
    -H 'anthropic-beta: experimental-claude-tag-2026-10-21' \
    -H "Authorization: Bearer $ANTHROPIC_API_KEY" \
    -d '{
          "allowed_hosts": ["api.example.com"],
          "auth": {
            "headers": [{"name": "Authorization", "value": "Bearer YOUR_TOKEN"}],
            "type": "bearer"
          },
          "display_name": "Internal billing API"
        }'
```